# Decision guide: two ways to switch off a listener in the email-agent demo

The email-agent demo in Anthropic's claude-agent-sdk-demos repository keeps its listeners, TypeScript scripts that handle email events, in `join(process.cwd(), "agent/custom_scripts/listeners")`. `ListenersManager` (in `ccsdk/listeners-manager.ts`) loads them into a `Map` keyed by listener `id`, creates their context objects, and invokes their handlers when events occur. A file can stay in that directory without running in two ways.

**Option A: set `enabled: false`.**

```typescript
export const config: ListenerConfig = {
  id: "package_tracking",
  name: "Package Tracking Watcher",
  enabled: false,
  event: "email_received"
};
```

The manager registers a module only when it exports `config` and `handler` and `config.enabled` is true. With this option the file is imported, then left unregistered, and the log reads "Skipped disabled listener". It will not show up in `getAllListeners()` or `getListener(id)`. Choose this for a finished listener that you want paused, with a log line confirming the pause.

**Option B: prefix the file name with an underscore.** `loadAllListeners()` clears the existing listeners, reads the directory, and loads files that end in `.ts` unless they start with `_`, returning the loaded `ListenerConfig` array. Renaming `package-tracking.ts` to `_package-tracking.ts` therefore keeps the loader from treating it as a listener at all. Choose this for a file that the loader should not import as a listener.

**When the change takes effect.** Both options apply at the next load. If `watchListeners(onChange)` is running, it monitors the directory with `watch` from `fs/promises`, and any change to a `.ts` file triggers `loadAllListeners()` followed by a call to `onChange` with the updated configs.